Amazon display campaigns can be assessed by the goal they pursue, the audience they address and their attribution, meaning how results are credited to ads. A review on those three criteria, together with suggestions for non-mutating optimization tests (tests described as not changing existing state), is what the Claude marketplace plugin Amazon Ads Optimizer – Automations.app offers under the skill name `amazon-ads-display-review`.